A third-year student has finished a thorough written memo on her asylum client's case and asks whether she still needs to meet the student replacing her. The `/semester-handoff` skill in Anthropic's claude-for-legal legal-clinic plugin says that she should, where feasible. The skill describes the written handoff memo as the record, but lists replacing a conversation among the things it does not do. Its reasoning is that "the memo captures facts; a conversation captures judgment and relationship context the memo can't." So the outgoing student keeps the memo as the lasting account of the case and also talks with the incoming student when she can, passing on the judgment and relationship context that did not fit on the page.